# How to plan a RAG pipeline for Claude

Retrieval Augmented Generation (RAG) gives Claude the relevant parts of a large document, called chunks, in place of the entire text. Planning a pipeline involves confirming the fit, picking a chunking strategy and laying out four steps.

## Confirm the fit

RAG works best with large documents or document collections when users ask specific questions that need only part of the content. The preprocessing it demands is repaid in three situations: the material exceeds what a single prompt can hold, responses need to be faster, or costs must be controlled over many queries.

## Pick a chunking strategy

Documents can be split into equal portions, along their headers and sections, by semantic meaning, or by some other strategy. Each option involves tradeoffs, so evaluate them for your own use case. Splitting a financial report by section, for instance, yields chunks such as Strategy Outlook, Risk Factors and Balance Sheet.

## Lay out the four steps

1. Split the document into smaller chunks using the chosen strategy.
2. When a user asks a question, analyze what they are looking for.
3. Find the chunks that are most relevant to that question.
4. Build the prompt to Claude with only those relevant chunks.

Step 1 is preprocessing, done on the documents themselves. Steps 2 through 4 take place for each question, so different questions about the same report can lead to different chunks in the prompt.